**`model.inference_geo` in Claude Managed Agents**

`model.inference_geo` pins the inference geography of a Claude Managed Agents agent. The July 2026 Claude Cookbook recipe "Data residency: pin an agent's inference geography" uses it to pin an agent to US-region inference and then confirms the pin on a session. The setting works alongside the workspace policy `allowed_inference_geos`. For a single session, the geography can be overridden with `agent_with_overrides`.